A museum audio-guide builder calls Claude from Ruby with a five-second limit, yet the logs show failures arriving well after five seconds. The developer also doesn't know which exception to rescue.

Both questions have answers in the Anthropic Ruby SDK. A timeout raises `Anthropic::Errors::APITimeoutError`. The delay comes from retries: timed-out requests are retried by default, up to two times, for three attempts in all. Setting `max_retries` to 0 disables that behavior.

```ruby
anthropic = Anthropic::Client.new
begin
  anthropic.messages.create(
    max_tokens: 1024,
    messages: [{role: "user", content: "Describe this sculpture for visitors."}],
    model: :"claude-opus-5-6",
    request_options: {timeout: 5, max_retries: 0}
  )
rescue Anthropic::Errors::APITimeoutError => e
  puts(e.cause)
end
```

`APITimeoutError` is a subclass of `Anthropic::Errors::APIConnectionError`, and its `cause` holds the underlying exception that explains why the request timed out.